Cleanup is the last item on the list for an engineer at a weather data vendor. A leaked credential still sits in the cluster, and he wants it gone without pulling it out from under something that is still reading it.

His Claude Enterprise MCP tunnel runs on Helm, and he has already switched it to a new Secret holding the new connect token. Before deleting anything, he prints the connect token Secret that each pod reads:

```bash
kubectl -n mcp-tunnel get pods -l app.kubernetes.io/instance=mcp-tunnel,app.kubernetes.io/component=gateway \
  -o jsonpath='{..env[?(@.name=="TUNNEL_TOKEN")].valueFrom.secretKeyRef.name}'
```

If the output holds the new name and no other, he deletes the old Secret, whose name he recorded earlier from `tunnel.connectTokenSecret`. If any other name appears, he does not continue. The Secret called `mcp-tunnel` stays in place. For an install with another name, that name replaces `mcp-tunnel` in these steps.